**Q: Where do I paste the AWS access keys for Bedrock in the Claude apps gateway config? The `auth` field in my example is empty, which looks like a mistake.**

The empty value is intentional. An Amazon Bedrock upstream, meaning the provider that serves Claude Code's model requests, looks like this in the Claude apps gateway's `gateway.yaml`:

```yaml
upstreams:
  - provider: bedrock
    region: us-east-1
    auth: {}
```

With `auth: {}`, the gateway uses the AWS default credential chain, which covers IRSA, an EC2 or ECS task role, environment variables and `~/.aws`.

Avoid static keys. Supply the credential with IRSA on EKS, an ECS task role, or an EC2 instance profile, depending on where the gateway runs. A non-US region also needs a `models` block in the same file.